# Design note: provisioning developer machines with a private GitHub plugin marketplace for Claude Code

## Goal

Each developer runs one shell command that registers the team's marketplace, a catalog of Claude Code plugins held in a private GitHub repository, and installs one plugin for the project. The command requires Claude Code v2.1.292 or later.

```bash
claude plugin install deploy-helper --marketplace your-org/plugins --scope project
```

## Where state lands

A marketplace already added from `your-org/plugins` is reused. Otherwise Claude Code adds it under the organization policy checks that govern `claude plugin marketplace add`, without a confirmation step. The declaration goes in the developer's user settings despite `--scope project`, and the terminal reports `Added marketplace: <name> (declared in user settings)` before installing.

## Which protocol the clone uses

Claude Code clones a private marketplace with existing git credentials and never prompts. With the `owner/repo` shorthand, the protocol can differ between machines: Claude Code checks whether the SSH key authenticates to `github.com`, choosing SSH when it does and HTTPS when it doesn't.

**Option A, keep the check.** SSH clones need the host in `known_hosts` already and a key that works without a passphrase prompt. Where a developer's git setup names an SSH program through `GIT_SSH_COMMAND`, `GIT_SSH` or `core.sshCommand`, Claude Code runs that program.

**Option B, fix the protocol.** Setting `CLAUDE_CODE_PLUGIN_PREFER_HTTPS=1` skips the check, and every shorthand clone uses HTTPS. Developers then need a git credential helper, such as access from `gh auth login`.

## Decision

The team takes option B so that all machines connect the same way.